**The naming rule in the anthropic-sdk-php REVIEW.md**

The naming rule in `REVIEW.md` of anthropics/anthropic-sdk-php covers new hand-written public names, parameters and options in the Anthropic SDK for PHP. In PascalCase and camelCase, an initialism must be in capitals unless it starts a camelCase name, and a product name that isn't an initialism must keep its capitals:

```
APIKey
UserID
GitLab
```

A word in the wrong case is reported as "Important". The rule does not apply to something that overrides or implements an existing name, parameter or option, or that is the same option on another client.